SDK call site, unrelated use of the same name, test, and documentation are the four classes that search hits fall into when upgrading the `anthropic` Python SDK from 0.x to 1.x. The class is assigned before anything is edited, and it fixes the action:

- An SDK call site is edited.
- An unrelated use of the same name, such as `urllib.parse`, is left alone.
- A test is edited, and it must remain a meaningful test.
- A docs page, README snippet or notebook inside the upgrade's scope is edited.